**Agent and span events in Claude Managed Agents**

Agent events and span events are two groups that a Claude Managed Agents client receives. The agent group reports what the agent does, and the span group serves observability:

```
agent.message
agent.thinking
agent.tool_use / agent.tool_result
agent.mcp_tool_use / agent.mcp_tool_result
agent.custom_tool_use
agent.thread_context_compacted
agent.thread_message_received / agent.thread_message_sent
span.model_request_start / _end
span.outcome_evaluation_start / _ongoing / _end
```

`agent.thread_context_compacted` marks automatic context compaction, and the two thread message events belong to multiagent sessions. The model request spans come with `model_usage` token counts.